One tool result in the Claude API's beta Messages endpoint (POST `/v1/messages`) can hold only a single browser state change for any given `download_id`. A file that both starts and finishes downloading within one browser toolset member call is therefore reported just as finished, with no `download_started` before it. A file that began in an earlier call is matched to its start by reusing the same `download_id`. In both cases the entry in the `browser_state` block's `state_changes` array is `BetaBrowserStateChangeDownloadCompleted`.